**Looking for a memory directory that isn't there**

An agent prompt that tells Claude to read notes from a mounted memory directory won't match how the Claude Managed Agents beta works on Amazon Bedrock, where stores aren't mounted that way. Memory comes through a toolset in the agent's tools. Unless you set another permission policy, that toolset's calls run with no approval, so the agent can delete memories as freely as it writes them. The toolset to add is `memory_toolset_20261030`.